**I seem to remember that Anthropic's customer stories page features T-Mobile and Harvey with a "count on Claude" line. Have I got that right?**

You have. The customer stories page at claude.com/customers features T-Mobile and Harvey as companies that "count on Claude." Each gets a paired statement that first says who relies on the company and then says that the company relies on Claude. For T-Mobile, the page states that over 140 million customers count on T-Mobile, followed by "T-Mobile counts on Claude." Harvey's lines read "The world's top lawyers count on Harvey" and "Harvey counts on Claude." Both the customer figure and the description of Harvey's users are claims made by Anthropic's page.